A cautious engineering manager is watching Claude provision her team's Slack agent. She notices that the command skips a confirmation step, and she would like to see what it will do before anything is created.

The CLAUDE.md of the Slack × Claude Managed Agents quickstart (anthropics/claude-quickstarts) gives Claude specific rules for `ant apply`, the `ant` CLI command that provisions the agent and environment. Claude should name the directories rather than pass `.`, and it should pass `--yes` because it has no terminal in which to answer the confirmation prompt:

```bash
ant apply --yes agents environments
```

For a preview, the same file names `--dry-run`, which shows the plan first:

```bash
ant apply --dry-run agents environments
```

The manager can ask for the dry run, read the plan, and then have the `--yes` version run.